For semantic search over a codebase that runs locally and connects to Claude via MCP, the Claude plugin marketplace lists a plugin named Lumen. Ory Corp is credited as its maker. The word "precise" in the plugin's summary is the listing's own description of the code search that Lumen offers.